A call to `registerCommandNetworkLists` in Anthropic Sandbox Runtime (srt) can succeed while every connection is judged as if the list had never been registered. One line under `SRT_DEBUG` reports the situation. It arises when traffic goes to an external proxy: the wrapped command is given no username for that proxy, and the username is what would carry the invocation's id, so there is nothing to match against a per-command allow list. The setting that puts srt in this state is `network.httpProxyPort` naming an external proxy.